A small theater's costume-inventory agent runs on Amazon Bedrock, and Claire is tired of retyping which garments are out for repair at the start of every conversation. She knows that the agent needs lasting notes but doesn't know whose instructions to follow.

Memory stores in Claude Managed Agents fit the need. A session begins with fresh context by default, and a memory store carries information from one session to later ones. Amazon Bedrock offers the feature in beta for all models, and the setup steps are in AWS's documentation.

Steps written for the Claude API won't carry over unchanged. On Bedrock, the agent uses memory tools that the service runs, with no directory mounted in the sandbox, and memory store requests take the `managed-agents-2026-04-01` beta header in place of `agent-memory-2026-07-22`.